`server-side-fallback-2026-07-01` is the beta that enables server-side refusal fallbacks, which let another model re-serve a declined request. In the Anthropic C# SDK it goes in `Betas` on a `client.Beta.Messages` call, next to `Fallbacks = new Default()`, the API's `"default"` form.

```csharp
Betas = ["server-side-fallback-2026-07-01"],
Fallbacks = new Default(),
```

Code for `claude-fable-5-2`, `claude-fable-5-1`, `claude-opus-5-6`, `claude-opus-5-5`, `claude-opus-5`, `claude-sonnet-5-6` and `claude-sonnet-5-5` should include both lines by default. Server-side fallbacks are documented only for the Claude API and Claude Models on Google Cloud (Anthropic managed).